A reply as short as "Keep Morning Brew and the Figma updates. Delete everything else." can finish an email cleanup. It answers a question posed at the end of a report that totals the flagged messages per category and per sender, names the mail that was left untouched, and asks if all of it should go or if certain senders should stay. Claude in Chrome produces that report after scanning Gmail, provided the user's prompt asked to see the list before any deletion.